List Code Artifacts (`GET /v1/compliance/apps/code/artifacts`) in the Claude Compliance API leaves three groups of Artifacts out of its results. It does not return Artifacts that have been permanently deleted, Artifacts that data retention has removed, or Artifacts whose owning child organization has since been deleted. These exclusions apply even when the request carries no filters at all.